**Q: I'm looking at `browser_toolset_20260801` in the Anthropic TypeScript SDK. Do I have to register `navigate`, `screenshot` and every click action as separate tools?**

No. `browser_toolset_20260801` is a toolset, which means one entry in `tools[]` declares a whole family of member tools: `navigate`, `screenshot`, `left_click` and the rest. You add that single entry through the SDK's beta Messages API.

Calls still come back one member at a time. Each call is a `tool_use` block in which `name` holds the member and `toolset_name` is `'browser'`. A screenshot request, for example, has `name` set to `screenshot` and `toolset_name` set to `'browser'`. Check `toolset_name` to tell browser calls apart from your other tools, and read `name` to see which action was requested.